So that it could be used across the organization, PwC's leaders began receiving a tool from partner Ussama Baggili's team. "We also started providing it to our leaders so they could use it across the organization," Baggili told Anthropic. The tool in question was the executive assistant his team had built in Claude Code, which he says produces a deck with PwC's branding, diagrams, workflows and content in minutes.